# Which Claude Code version does your plugin task need?

Some plugin commands in Claude Code depend on the installed version. Find your task below.

**You want to see or save unset `userConfig` options from the shell.** `userConfig` options are the settings that a plugin's manifest declares. The shell command `claude plugin configure` lists those still unset and stores values piped in on stdin, and it requires v2.1.285 or later. The in-session route is `/plugin configure my-plugin@my-marketplace`, which opens the configuration dialog.

**You want to set a bundled server's keys.** A plugin may ship an MCPB bundle file whose MCP server declares its own `user_config`. Those keys are written `<server>.<key>`, and setting them also requires v2.1.285 or later:

```shell
claude plugin install my-plugin@my-marketplace --config <server>.<key>=VALUE
```

A key that nothing declares produces `isn't declared in this plugin's userConfig or by its bundled MCP servers.` A bundle referenced by URL is an exception: it isn't read during install, its keys go unlisted, and the message directs you to `/plugin` to configure it.

**You want to validate a directory that is both a plugin and a marketplace.** `claude plugin validate <path>`, or `/plugin validate <path>` in a session, reads `.claude-plugin/plugin.json` and `.claude-plugin/marketplace.json` when both are present. Before v2.1.289 such a directory was validated only as a marketplace. Errors show as `Found N errors` and `Validation failed` with exit code 1; rerun after each fix until none remain.

**You want to state a range of Claude Code versions in your manifest.** Set `claude-code` under `engines` to a semver range such as `">=2.1.0"`. Any value Claude Code can't read as a range makes the validator print `Must be a version range such as ">=2.1.0"; got "<value>". It will be ignored at load time.`